`downloadFile(messageId, fileUrl)` is a chat client method in the Zoom Video SDK for Web that downloads a file from a chat message. Awaited with two arguments, it returns a cancel function. With `true` as a third argument it gives the file as a blob, and `URL.createObjectURL(blob)` converts that blob into a URL for an image or a download link.

```javascript
const messageId = 'msg123';
const fileUrl = 'https://...';

const cancelFn = await chatClient.downloadFile(messageId, fileUrl);

const blob = await chatClient.downloadFile(messageId, fileUrl, true);
const url = URL.createObjectURL(blob);
```